A volunteer coordinator at a food bank, Tomasz, needs a page where helpers can register for shifts. He can explain exactly what the page should do, but he has nowhere to run it, nowhere to keep the entries, and no link to send out.

Macaly Cloud, a plugin in the Claude marketplace, fills those gaps by connecting Claude to the hosting, databases and tools needed to build and run websites and web apps. The division of work is simple. Tomasz describes what he needs. Claude can then create it, save its data in a database, and publish it at a URL that he can share. For the food bank, that means the registration page gets built, the shift entries are stored, and he ends up with an address to pass along to his volunteers.